`Cache-Control: private, no-store` accompanies partial tiles of the Access Transparency transparency log (beta), which the Compliance API serves under `/v1/compliance/transparency_log/tile/`. A partial tile is one that has not filled yet, and it is superseded as the tree grows. Full tiles are the opposite case. They are immutable, so their responses carry `Cache-Control: private, max-age=604800, immutable` instead.